**Claude Opus 5 returns a 400 for some of my requests with thinking disabled, but not all. When exactly is it rejected?**

Two situations trigger it. On Claude Opus 5, `thinking: {"type": "disabled"}` fails with a 400 error when effort, the setting that controls token spending, is `xhigh` or `max`. It also fails when combined with a per-message effort change, where a per-message `output_config` switches the level mid-conversation.

Either remove the `thinking` field or request adaptive thinking explicitly, as in this Python call, which keeps a small `max_tokens` for brevity (use a large one for real `xhigh` work):

```python
import anthropic

client = anthropic.Anthropic()

response = client.messages.create(
    model="claude-opus-5",
    max_tokens=4096,
    thinking={"type": "adaptive"},
    messages=[{"role": "user", "content": "Explain optimistic locking."}],
    output_config={"effort": "xhigh"},
)
```